**I listed two hosts in the Claude Code sandbox's `allowedDomains`. I assumed that was a hard allowlist, so why could an engineer still approve a third host?**

By itself, `sandbox.network.allowedDomains` is not a hard limit. It only skips the approval prompt for the hosts it names, which leaves an engineer free to approve a different host or to add one in their own settings. To make it strict, set `allowManagedDomainsOnly` to `true` in managed settings, the Claude Code settings that your platform team deploys:

```json
{
  "sandbox": {
    "enabled": true,
    "network": {
      "allowedDomains": ["git.internal.example.com", "registry.npmjs.org"],
      "allowManagedDomainsOnly": true
    }
  }
}
```

From then on, only the managed list counts. A sandboxed shell command that tries any other host is refused, and no prompt appears.